**Does a new Claude for Government organization get seats automatically from its billing account?**

No, giving it seats is a step you take. After adding an organization in Claude for Government, a tenant administrator assigns it seats on the Seats page, and this has to happen before people can use the organization.

One case is different. The billing account, which is where an organization's credits and seats come from, may have no pool of seats. If so, the organization needs a seat tier of its own instead. Alongside seats, remember the routing rule on the Identity and access page that places people in the organization.